**Runbook: retiring a prototype on Claude Platform on AWS**

Use these steps when a Claude Managed Agents prototype is shut down and leaves an environment, a vault, a memory store and a webhook behind. Claude Platform on AWS authorizes each API route through an AWS IAM action with the `aws-external-anthropic` prefix, so confirm the grants before you start.

1. **Take inventory.** `ListEnvironments` allows `GET /v1/environments`, `ListMemoryStores` allows `GET /v1/memory_stores`, and `ListWebhooks` allows `GET /v1/webhooks`.
2. **Copy out anything worth keeping from the memory store.** One action, `GetMemoryStore`, reads the store at `GET /v1/memory_stores/{id}` and its `/memories`, `/memories/{id}`, `/memory_versions` and `/memory_versions/{id}` routes.
3. **Retire the memory store.** Choose `POST /v1/memory_stores/{id}/archive` (`ArchiveMemoryStore`) or `DELETE /v1/memory_stores/{id}` (`DeleteMemoryStore`). Each action covers only its own route.
4. **Retire the environment.** The pair here is `POST /v1/environments/{id}/archive` (`ArchiveEnvironment`) and `DELETE /v1/environments/{id}` (`DeleteEnvironment`).
5. **Decide between the vault and its credentials.** `ArchiveVault` (`POST /v1/vaults/{id}/archive`) and `DeleteVault` (`DELETE /v1/vaults/{id}`) act on the vault itself. If other projects share the vault and only the prototype's credential should go, call `POST /v1/vaults/{id}/credentials/{id}/archive` or `DELETE /v1/vaults/{id}/credentials/{id}`. Both need `UpdateVault`.
6. **Remove the webhook.** Environments, vaults and memory stores have an archive route, but webhooks have none. Call `DELETE /v1/webhooks/{id}`, which requires `DeleteWebhook`.

To verify the work in AWS CloudTrail, look in both event types. The environment and memory store calls are logged as Data events, while the vault, credential and webhook calls are logged as Management events.